**A pause at the start of the first session after an update**

Dmitri, a backend developer, updated Claude Desktop, opened a session and found it waiting before it began. He wondered whether the update had failed.

It hadn't. The session was waiting for the Claude Code download. Claude Desktop v6.6395.0 (2026-11-17) changed sessions to wait for that download after an app update, instead of starting a much older copy of Claude Code left on the computer. Dmitri only has to let the download finish.

Third-party deployments differ in two ways. There, only Code sessions wait. And if the download doesn't finish in time, an older copy still starts. A colleague of Dmitri's on a third-party deployment with a slow connection could therefore still end up in a Code session that runs the older Claude Code.